**`claude-opus-5-6` and `max_tokens=16000` in Agent Skills examples**

`claude-opus-5-6` is the model used in Anthropic's introductory Python examples for Agent Skills, paired each time with `max_tokens=16000`:

```python
model="claude-opus-5-6",
max_tokens=16000,
```

Those two values appear in the presentation, spreadsheet, Word and PDF requests alike. The rule behind the choice of model is broader than one name: in a Claude Messages API request that uses Agent Skills, `model` has to be a model that supports the code execution tool, the tool that Skills require.